**Our stored copy of Claude Academy enrollments drifts from the Admin API's list: old courses turn up for existing staff, and a few records vanish. What could members be doing?**

Two member-driven changes can explain it. A member can move an enrollment from a personal account to your organization, and once moved it counts toward your organization, so it becomes eligible for the list from `GET /v1/organizations/academy/enrollments`.

In the other direction, an enrollment is deleted when the member deletes their Claude Academy data or deletes their Claude account. Bear in mind also that the list covers only current members, so a missing record isn't always a deleted one.